**Changing Claude plans mid-holiday: do I lose the 2x?**

That depends on where you're moving. The Holiday 2026 usage promotion makes Claude usage go twice as far from December 21, 2026 at 11am PT to January 3, 2027 at 4pm PT, and it stays with you if you switch between Pro, Max and Ultra. Going from Pro to Max, for example, keeps the offer. A move to a Team plan is riskier: if you make it after December 21, 2026 at 10am PT, you may lose the offer. The promotion's one-time limit reset has its own rule, and you can't use it if you move to a smaller plan.